**Environment (Claude Managed Agents API)**

An environment in the Claude Managed Agents API is a reusable object with a name and a `config` covering its type, networking and packages. Unlike an agent, an environment is not versioned. It is created with `POST /v1/environments`. In the call below, `$BASE` is `https://api.anthropic.com/v1`, and `H` is an array of the request headers, including `anthropic-beta: managed-agents-2026-04-01`.

```bash
curl -sS --fail-with-body "$BASE/environments" "${H[@]}" -d '{
  "name": "<name>-env",
  "config": {"type": "cloud", "networking": {"type": "unrestricted"},
             "packages": {"pip": ["pandas"], "npm": []}}}'
```

The `ant` CLI offers the same operation as `ant beta:environments create`.